Greg, a backend developer, finished several courses on anthropic.skilljar.com, Anthropic's old course site, and treats it as his permanent record, linking there whenever someone asks about his training. That won't hold: the site closes in early December. Once it does, he won't be able to sign in, view his history, or download certificates there. He has two things to do before the closure. One is importing his history into Claude Academy, Anthropic's free home for courses on AI and Claude. The other is saving any certificate PDFs he wants to keep, since the old site won't offer those downloads afterward.